**Does the SDK come with something that vets file paths for browser uploads, or is that on me?**

*Right now Chromium runs in the same container as my agent, though that may change.*

Each SDK ships one file policy class for the browser toolset, which is in beta:

```python
from anthropic.tools.browser import BetaLocalFilePolicy
```

```typescript
import { BetaNodeFilePolicy } from "@anthropic-ai/sdk/helpers/beta/toolsets/node";
```

Both check paths on the filesystem of the process that runs the SDK. That suits your current layout as long as the browser shares that filesystem, and a browser that shares it is the only kind the shipped policy protects. Once you move to a remote or hosted browser, the shipped class no longer covers it, and that browser needs a different setup.